**Do you pay for reasoning that the model never saw?**

No. If a history containing Claude Fable 5.1 thinking is sent to Claude Opus 5 or Claude Fable 5, those blocks are unreadable to the older model, are left out of that one call, and add nothing to the bill. Reasoning that the model does receive is charged: thinking from Claude Opus 5 or Claude Fable 5 replayed to Claude Fable 5.1 is kept, read and counted in input tokens. On the Claude API, the unbilled direction is called a downgrade and the billed one an upgrade.